The board of a regional theatre meets on Thursday, and Amara, who handles its marketing, has been asked how ticket advertising performed. She advertises on Meta, TikTok and Google Ads, and she would rather bring a single report than three separate exports.

That job belongs to `ads-report`, one of the components of the Hermoso Ads Reporting plugin for Claude. Hermoso AI, the plugin's maker, describes it as pulling "one honest performance report" across the user's own connected ad accounts with Hermoso. It covers Meta, Google Ads, LinkedIn, TikTok, Microsoft Advertising, Reddit, Pinterest, X and ChatGPT Ads, so all three of Amara's networks are included.

She needs a Hermoso account, free to start, with the theatre's ad accounts connected. The plugin is read-only, so pulling the report does not alter her campaigns.